A museum archive tags scanned catalogue text with Claude in large overnight runs, while staff use other models during the day. The engineer wants an hour-by-hour view of only those runs, without sorting rows by hand afterward.

Three filters on the usage endpoint of the legacy Usage and Cost API narrow the report: `models[]` for the model, `service_tiers[]` for the service tier and `context_window[]` for the context window. The request below returns hourly usage that matches all three:

```bash
curl "https://api.anthropic.com/v1/organizations/usage_report/messages?\
starting_at=2025-01-15T00:00:00Z&\
ending_at=2025-01-15T23:59:59Z&\
models[]=claude-opus-5-6&\
service_tiers[]=batch&\
context_window[]=0-200k&\
bucket_width=1h" \
  -H "anthropic-version: 2026-10-21" \
  -H "x-api-key: $ANTHROPIC_ADMIN_KEY"
```

Note that `context_window[]` is singular while the other two names are plural. The endpoint needs a Claude Console organization and Admin API credentials; new integrations should use the beta Usage and Cost Analytics API.